HD Video Upscaler, a Claude marketplace plugin for videos in a MegaScenes library, does its upscaling with Topaz or SeedVR2 upscalers. According to the plugin's listing, these upscalers "sharpen the existing footage without redrawing it." The listing also says that three properties of the video are kept through the process: its length, its sound and its frame rate.